A team moving its admin scripts to Claude Platform on AWS will find that the legacy reports, `GET /v1/organizations/usage_report/messages` and `GET /v1/organizations/cost_report`, are unavailable, along with invites, members, workspace members, API keys and rate-limit reports. Usage and spend can still be read through the beta usage and cost analytics endpoints. Besides those, the Admin API on AWS offers only the workspace, telemetry destination and CMEK (customer-managed encryption key) external-key endpoints.